**`!restart` in Claude Tag**

`!restart` archives the current Claude Tag session and starts a fresh one in its place. Send it alone:

```text
@Claude !restart
```

Use it when a session is stuck or is carrying context you don't want the next reply to build on. Claude confirms once the replacement session is ready. If the restart can't complete, Claude tells you, and you can run `!restart` again. The command needs the same access as messaging the session directly, so someone who can only observe a thread can't restart it.